As entries join and leave the anthropics/claude-plugins-community marketplace, the owner baseline (the stored map of owner logins to GitHub account ids) falls out of step with the corpus. After new entries merge, it is normal for a live owner to be absent from it, and the `owner-liveness-sweep` action flags that owner as `unbaselined`. Owners still recorded after their entries have left the corpus are flagged as `baseline_orphans`. Each has Info severity, and the sweep's `refresh` mode handles both by adding the first kind and pruning the second.